A Linux hobbyist has a shell profile that redefines `which` as a function with its own output format. When Claude Code checked whether a compiler was installed, the customized output muddied the result, so he started unsetting the function before every launch.

That ritual is no longer needed on Claude Code 2.1.314 or later. The October 30, 2026 release changed the shell behind the Bash tool, the tool Claude uses to run commands, in two ways. It clears any inherited `which` alias or function. It also stops passing exported `which` and `unsetenv` functions on to commands. As a result, `which` inside the Bash tool is the system command or the zsh builtin.

He can launch Claude Code with his profile as it is. The flip side is that commands Claude runs through the Bash tool can't depend on his custom `which`, or on an exported `unsetenv` function, being present.